**I run several Claude Code sessions that message each other. Does an incoming message cost anything in a session I'm not using, and can I stop delivery?**

Yes on both counts. When a session is sitting idle and another of your sessions sends it a message, Claude Code delivers that message as a new turn. Claude reads the receiving session's full context every time this happens, which can push usage up in a session that has been open for hours.

To prevent that, set `crossSessionInbound` to `hold`. With that value, Claude Code holds inbound messages instead of delivering them.